**GitHub connector refused by a proxy that never asks for a password**

Wei's workplace proxy signs devices in with Kerberos, so nobody types credentials. Still, the built-in GitHub connector in Claude Desktop on 3P (third-party) cannot get through, and Wei has resorted to pasting issue text into the conversation by hand.

The connector's server gets the proxy's address and no credential. A proxy that signs devices in with NTLM or Kerberos therefore refuses it. The server cannot prompt for a username and password either.

The workaround sits on the device. Wei's administrator runs a local forwarding proxy that authenticates to the corporate proxy, for example Cntlm or Px. The OS proxy settings, or the `egressProxyUrl` managed configuration key (Claude Desktop 1.44121.1 or later), then point at that local proxy, which handles authentication for the traffic it forwards.